**Instruction text and screenshot placement in a user turn**

A user turn's `content` array in a Claude API computer use request can hold both instruction text and a screenshot image, and the order matters. Put the instruction text first and the screenshot second. With the target already described before the image is processed, click accuracy improves. For instance, the text "Open the Settings menu in the top bar" should come ahead of the `image` block showing the desktop. Computer use is the tool through which models such as Claude Opus 5.5 operate a desktop with mouse and keyboard.